**Debugging checklist for a rejected request with returned thinking**

A Claude API call comes back with a 400 error, and its messages include thinking blocks, the reasoning from previous assistant turns. One thing to check is whether anything sent before has changed: was an earlier message reworded, the system prompt revised, or a tool modified? Any of those edits can produce the failure when thinking blocks are sent back. The risk applies to models with preserved thinking, where editing can break the request and not merely miss the prompt cache.